`sensitive: true` marks a config secret in the `user_config` of an MCPB manifest. The host stores such a value in the OS keychain and delivers it to the server through an environment variable. Anthropic's `build-mcpb` security reference, in the `mcp-server-dev` plugin, says these secrets should not be logged or included in tool results, and that secrets should never be stored in plaintext files. If the host's keychain integration is not enough, it directs developers to `keytar` for Node or `keyring` for Python.